A stem cell biologist wants to study how transcription changes in differentiating cells rather than only a static picture of them. His labmate has a different headache: datasets produced with different technologies differ so strongly that they are hard to combine. The scvi-tools skill in Anthropic's bio-research plugin answers both in the last two branches of its quick decision tree.

When RNA velocity is needed, the tree recommends veloVI, whose primary use the skill gives as transcriptional dynamics. The biologist would read `references/rna_velocity_velovi.md` for the steps.

When there are strong cross-technology batch effects, the tree recommends sysVI, which the skill describes as system-level batch correction. The labmate's file is `references/batch_correction_sysvi.md`, listed among the skill's workflows as covering advanced batch methods. The condition on sysVI is specific: batch effects that are strong and run across technologies.